**Q: What goes in .gitignore for plugin settings?**

Two patterns. The plugin-settings skill, part of the plugin-dev plugin in anthropics/claude-plugins-official, says always to add these:

```gitignore
.claude/*.local.md
.claude/*.local.json
```

The first line covers the `.claude/plugin-name.local.md` files in which Claude Code plugins store per-project settings and state. The second covers files in `.claude/` that end in `.local.json`. The skill treats settings files as user-managed and kept out of git. It also tells plugin authors to document this `.gitignore` entry in the plugin's README.